More than 800,000 apps in five months is the output figure Anthropic reported in a customer case study, covering the five months leading up to it. The apps were built by users of a platform where an AI agent does the building, and many of the people behind them had no history of writing code. The platform is Anything, a North American startup whose agent is powered by Claude and the Claude Agent SDK.